Raj administers developer laptops at an engineering company whose traffic passes through a network proxy. He wants Claude Code to make fewer unnecessary connections when it launches, and he has seen it try again and again to reach an MCP server that the proxy blocks.

Two items in Claude Code 2.1.290 apply. The environment variable `CLAUDE_CODE_DISABLE_NONESSENTIAL_TRAFFIC` was changed to also skip the startup connection warm-up, so on machines where Raj sets it, that warm-up no longer happens.

The release also improved MCP startup behind a network proxy. A server that the proxy blocks, which shows up as an HTTP 403 response, is no longer retried three times. Raj's blocked server falls under that condition when the proxy answers with a 403.